Content that was once strong can be placed in a queue to refresh, maintain or investigate. In the Claude marketplace plugin Search Console Skills, made by Automations.app, such a queue is built from editorial context together with longitudinal Search Console evidence, which is evidence tracked across time. The skill described as doing this is `sc-content-decay-portfolio`.